**Which subjects are safe to list in a Claude Tag federated access rule**

Not every subject you come across, for instance in a log of rejected requests, belongs in a gateway, AWS, or Google Cloud rule for Claude Tag's federated agent access. Leave out any candidate that doesn't begin with `wimse://identity.anthropic.com/org/<your organization ID>/agent/`, and delete existing entries with the same defect. That opening string, which contains your organization ID, is called the **Subject prefix**.